# Search guide: finding the lines a model migration is likely to touch

A few text searches give a rough preview of the diff from `/claude-api migrate`, the `claude-api` skill's subcommand for moving code to a newer Claude model.

**Search for typed model constants.** A constant like `Model.CLAUDE_OPUS_4_8` is swapped just as a plain model ID is, for example to `Model.CLAUDE_OPUS_5_5`, in all supported languages. The skill labels each file a caller, a model definer or an opaque string reference before it edits.

**Search for beta message calls.** During beta header cleanup, the beta method gives way to the standard method:

| Language | Beta call | Standard call |
| --- | --- | --- |
| Base form | `client.beta.messages.create()` | `client.messages.create()` |
| Go | `client.Beta.Messages.New()` | `client.Messages.New()` |
| Java | `client.beta().messages().create()` | `client.messages().create()` |
| C# | `client.Beta.Messages.Create()` | `client.Messages.Create()` |
| PHP | `$client->beta->messages->create()` | `$client->messages->create()` |

**Search for `temperature`, `top_p` and `top_k`.** These hits disappear when the target is Claude Opus 4.8 or Claude Opus 4.7. For those two models, also look for code that shows reasoning to users, which gains `thinking.display: "summarized"` to restore thinking summarization. Coding and agentic use cases on them receive a recommendation of `xhigh` for `output_config.effort`.

**Search for places that read response content.** A test for `stop_reason: "refusal"` is added ahead of the read. Look for existing fallback code as well, since code that targets earlier preview shapes is updated.